**Q: I've piled up a bunch of test mockups and throwaway decks while playing around with Claude. How do I get rid of one?**

In Claude Desktop for Claude for Government, delete it from the Artifacts page, which lists what you made with Design and Slides, the beta feature for creating designs and slide decks:

1. Click **Artifacts** in the sidebar.
2. Open the menu on the design or deck.
3. Select **Delete**.
4. Confirm.

The steps are the same for a design and for a deck. These items are kept only on your computer, so if there's one you want a copy of, open it and export it before you delete it.